An owner who prefers Canva gets the weekly growth brief as a new Canva Doc on each run, named with the date, with tables converted to lists. A Notion preference yields a page at a named destination that never overwrites existing content, and docx or md preferences yield a DOCX or markdown file. Without a working Notion or Canva connection, the brief arrives as the HTML visual artifact, along with an explanation of the switch. These delivery rules are part of the marketing-monday skill in Anthropic's Small Business plugin.